Shoppers who want to track an order, get sizing guidance or product information, find a store, check inventory availability, learn the return policy or start a return, manage an account, or ask about a gift card are making routine inquiries that a virtual assistant can handle. More complex issues go to human agents. This division of work defines the AI-powered customer service and support pilot, one of three strategic pilots in Anthropic's Enterprise AI Transformation Guide for Retail.